**My job queue reports `queued`, `in_progress`, `done` and `error`. Can those go straight into the `status` of a tool result?**

Translate them first. The `status` field of a `tool_result` block on the Claude API has exactly three values:

- `running`: the call hasn't ended and accepts more results. Your `queued` and `in_progress` states fit here.
- `completed`: the call has ended. A block with neither `status` nor `is_error` means the same thing.
- `failed`: the call has ended with an error, which is equivalent to `is_error: true`.

Sending `running` as a call's first result is what makes the call async. That requires a custom tool, the wait tool (`wait_20261101`) in `tools`, and a model that supports async tools.